Players of an interactive fiction game can cut the narrator off mid-scene. Afterward the Python server keeps unfinished passages in memory and the typing cursor blinks on, because the code waits for a final message that does not come.

With event deltas in Claude Managed Agents (beta), the buffered `agent.message` might never arrive when a turn errors or is interrupted. The `span.model_request_end` event still does, and it means no further deltas are coming. Close every preview still open at that point, and end the session-level read loop on `session.status_idle`:

```python
case "span.model_request_end":
    for event_id in previews:
        print(f"closing preview for {event_id}")
    previews.clear()
case "session.status_idle":
    break
```

In this Python SDK loop, `previews` holds snapshots keyed by event ID. Whatever remains in it was never reconciled and should not be treated as final text.